**Q: Got a file ID from the Claude Files API. Shortest way to write that file to disk in C#?**

Download it, open the response as a stream, and copy that stream into a local file. With the Anthropic C# SDK, version 12.41.0 or later and no beta header:

```csharp
using System.IO;
using Anthropic;

AnthropicClient client = new();

using var download = await client.Files.Download("file_011CNha8iCJcU1wXNR6q4V8w");
await using Stream body = await download.ReadAsStream();
await using FileStream target = File.Create("output.csv");
await body.CopyToAsync(target);
```

`Download` returns an `HttpResponse`, and `ReadAsStream()` exposes its body. `File.Create` opens the destination, here `output.csv`, and `CopyToAsync` moves the content across. Swap in your own file ID and output path.